**Q: All the file-writing tools in Claude's Microsoft 365 connector start with "sharepoint". So Claude can't save anything to my OneDrive, right?**

It can. Despite the prefix, the `sharepoint_*` file tools also work in OneDrive, wherever you already have edit access. OneDrive for Business stores files in a SharePoint library, so the same tools cover both.

When your organization has enabled write tools, these seven are exposed, and each requires `Files.ReadWrite.All`:

- `sharepoint_upload_file`: create a new file in a library or folder
- `sharepoint_update_file`: replace an existing file's content
- `sharepoint_create_folder`: create a new folder
- `sharepoint_rename_item`: rename a file or folder
- `sharepoint_move_item`: move a file or folder
- `sharepoint_copy_item`: copy a file or folder
- `sharepoint_delete_item`: send a file or folder to the recycle bin